**How to permission a Claude Tag warehouse service account, following Anthropic's data team**

These steps come from "Self-service data analytics in Slack: how Anthropic deploys Claude Tag for ad-hoc questions" by Clement Peng and Lily Zhao, published August 13, 2026. The article gives the data team's five most important learnings from the past year, spanning distribution, permissions, freshness and observability. The steps below cover the access model and the first two of the team's five approaches to permissioning.

1. **Understand who is querying.** Claude Tag reaches the warehouse as a service account, not as the person who asked. The team considers this the right design, since Slack users then need no direct warehouse credentials. The consequence is that everyone able to mention the bot has the bot's data access, and no per-user row-level security applies. The team warns that this is easy to get wrong and hard to undo.

2. **Limit the account to governed data.** At Anthropic it can read the semantic layer's output tables and the curated marts feeding them. Raw event streams, staging schemas and personal sandboxes are off limits. When a question needs data beyond that boundary, Anthropic's agent says so and does not guess, which the team favors because such data hasn't been validated.

3. **Classify personally identifiable information (PII) by column.** Governed data isn't automatically PII safe; a curated table can still carry an email address. Anthropic keeps a data catalog with column-level lineage. Claude scans new columns and flags likely PII candidates, a human applies the classification in the column's metadata, and lineage carries the label to derived tables.

4. **Deny the account PII clearance.** Column-level access controls then let the agent query a table while its sensitive columns remain unreadable.